**Q: All I have is a rough feature idea, and my team wants a proper requirements doc. Can Anthropic's Product Management plugin start from that little?**

Yes. The `/write-spec` command in Anthropic's Product Management plugin writes a feature spec or a structured product requirements document (PRD) from a problem statement or a feature idea. The output includes user stories, requirements prioritization, success metrics, and scope management.

In the plugin's example workflow, the user says "We need to add SSO support for enterprise customers", is asked about target users, constraints, and success metrics, and then receives a full PRD. The plugin's `feature-spec` skill addresses the same area, covering PRD structure, user stories, requirements categorization, and acceptance criteria.